**Does getting into the dreams preview come with its own creation quota, or a setting I can turn up?**

The default rate limits are what apply. For as long as dreams in Claude Managed Agents remain in research preview, requests that create a dream (the asynchronous job that rebuilds a memory store from past sessions) are subject to those defaults. In the Python SDK, that is the `client.beta.dreams.create` call.

The route to higher limits is Anthropic's support team: contact them at https://support.claude.com. Don't confuse this with the input cap, which is a separate constraint. Each individual dream takes between 1 and 100 sessions, while the rate limits concern the creation of dreams.